Tokens for fallback credit are issued only to requests that opted in beforehand. Fallback credit is a Claude Platform beta that bills a retry's cached tokens at the fallback model's cache read price, and the token that unlocks this comes with the refusal. The refused request must itself have carried this beta header value:

```
fallback-credit-2026-07-01
```

If it did not, the refusal has no token, and one cannot be obtained afterward.